OpenTelemetry destination requests in the Admin API are sensitive actions for a Claude Console organization, calling for an access token with the `org:admin` scope. The test request is included along with those that modify a destination. Paths start after `/v1/organizations`:

```
POST   /telemetry_destinations                                              add
POST   /telemetry_destinations/{destination_id}                             change
DELETE /telemetry_destinations/{destination_id}                             delete
POST   /telemetry_destinations/{destination_id}/workspaces/{workspace_id}   add a workspace
DELETE /telemetry_destinations/{destination_id}/workspaces/{workspace_id}   remove a workspace
POST   /telemetry_destinations/{destination_id}/test                        test
```